**Timer or something else? I was about to fire a "please report progress" nudge at my Claude agent every N seconds, figuring that's what Anthropic's sample does.**

Anthropic's sample goes by steps, not seconds. In the Claude Platform thinking example "Reminding a quiet agent to send progress updates," the trigger is a count of silent tool-calling steps, which are the steps where the agent called a tool and said nothing.

That count is what leads to the reminder, and the reminder is a turn-scoped system message asking Claude for an update. To follow the same design, have your tool loop tally the steps in which the agent stayed silent and use that tally to decide when to send the message.